A deploy script for a crossword generation service wraps its session code in careful error handling, in case the model giving guidance turns out to be a bad match for the model doing the work. The script crashes much earlier, with a 400 on the step that saves the agent.

That is where Claude Managed Agents (beta) checks the match. An advisor is a model that the agent's primary thread consults mid-turn, and the agent-advisor pairing is validated when the agent is saved. Two conditions apply. The advisor model must meet a minimum capability bar, and the agent's own model must not be more capable than the advisor. Models of equal capability may pair. An invalid pair returns a 400.

The error handling therefore belongs around the save. A valid pair to start from is an agent on `claude-sonnet-5-6` with `"advisor": {"type": "enabled", "model": "claude-opus-5-6"}` in its `multiagent` block.